A browser, a command line and a terminal UI are the three surfaces that the Model Context Protocol (MCP) Inspector V2 Working Group covers in `modelcontextprotocol/inspector`. For the browser, the group builds a Mantine and TypeScript front-end called the Web Inspector UI. For command-line use it builds the CLI Inspector, and for a terminal interface the TUI Inspector; these two share the common code architecture named Inspector Core.